Creating an installation setting and changing one are the same request in the Claude Enterprise Plugins API. For an organization-owned plugin, pick a target (`organization` or a group's `rbac_group_` ID) and send one of four values: `not_available`, `available`, `auto_install` or `required`. If the target already holds that value, nothing changes. The value goes in the mandatory, sole body field `installation_preference`, written `InstallationPreference` in C# and Go and `installationPreference` in Java and PHP. With an Enterprise Admin API key scoped to `write:plugins`, call `POST /v1/organizations/plugins/{plugin_id}/installation_settings/{target}`; the response is the setting.